**Q: Prerequisites for the plan mode play in the AI-native SDLC playbook?**

The list is short. For infrastructure, you need Claude Code with access to the repository, since plan mode is where Claude reads the codebase and drafts a plan without editing files. For input, bring the intent artifact, meaning `intent.md` or `spec.md`, if one exists for the change. A `CLAUDE.md` file also helps, though Claude Academy's playbook describes it as helpful rather than required. With those in place, you start the Claude Code session in plan mode, hand over the artifacts you have, and ask Claude for an implementation plan.